Claude for M365 is a set of add-ins, powered by Claude, that run inside Microsoft 365 apps. The set covers four apps, and each has its own named add-in: Claude for Excel, Claude for PowerPoint, Claude for Word, and Claude for Outlook. Because the add-ins work within the Microsoft 365 app itself, a person can talk to Claude about the file or email that is open and ask for reading or editing help there.